`setupTokenSecret`, `caSecret` and `serverCertSecret` are the three keys that choose the certificate option in the Helm `values.yaml` of a Claude Enterprise MCP tunnel. Each one sits in the `certificates` block and names a Kubernetes Secret. `setupTokenSecret: tunnel-setup` selects a setup token, `caSecret: tunnel-ca` selects your own certificate authority (CA), and `serverCertSecret: tunnel-tls` selects your own server certificate. The starting file uses the setup token form:

```yaml values.yaml
certificates:
  setupTokenSecret: tunnel-setup
```

If you bring your own CA or your own server certificate, replace this entire block with one that holds the matching key.